# An annotated create call for a Claude API user profile (Python SDK)

The call below registers a company that purchases API access through your gateway. A user profile is the Claude Platform record that identifies one such end customer's traffic.

```python
import hashlib
import anthropic

def digest(value):
    return hashlib.sha256(value.strip().lower().encode()).hexdigest()

client = anthropic.Anthropic()

profile = client.user_profiles.create(
    access_type="passthrough",
    name="Harbor Freightways GmbH",
    external_user_details={
        "reference_id": "acct-4417",
        "country": "DE",
        "email_hash": digest("ops@harbor.example"),
    },
)
```

**`access_type`.** Reselling API access calls for `passthrough`, and you have to state it. Omitting the field yields `application`, the type for customers who use your product.

**`name`.** This is the real-world name, and for a company the legal name where you know it. When you can't share the name, drop this argument and send `name_hash` inside `external_user_details`.

**`reference_id`.** The value is your own stable identifier for the customer. It isn't required to be unique.

**`country`.** The customer is in Germany, so the value describes Germany regardless of where your business is.

**`email_hash`.** No field accepts a plain email address. You pick the hash function and compute the value yourself; SHA-256 over trimmed, lowercased text is just this example's choice. Hashes let Anthropic see which of your profiles share a name or address, and they match only when computed identically, so apply one function and one treatment of case and whitespace to all profiles.

**Not shown.** The request also accepts `metadata` and, within `external_user_details`, `entity_type`, `onboarded_at` and `account_status`. Apart from `passthrough` for a customer buying API access, every field is optional. Keep protected health information (PHI) out of all of them, because the user profiles API isn't a HIPAA-eligible service.